The Evernote MCP server manages tasks inside notes, according to the Evernote plugin's listing in the Claude marketplace. The server, which connects an Evernote account to AI tools, can create tasks and update their status and due dates. It can also find the tasks that the user owns or has been assigned, filtered by priority.